**`claude purge` on Windows**

`claude purge` was changed on Windows in Claude Code 2.1.345 (December 10, 2026). In a few setups, it began leaving data in place and exiting with status 1. One such setup is a `~/.claude` folder linked to a network share. When this happens, the command's output lists what to delete by hand.

```
claude purge
```